# Design note: porting a Claude structured outputs model from Java to PHP

The Java and PHP SDKs for the Claude API can each generate the structured outputs JSON schema from a class, but a line-by-line port can change what the schema demands. Three areas need attention.

**Optional fields.** In Java, a class-derived schema requires all of its properties, and the SDK pays no attention to the `false` in `@JsonProperty(required = false)`. PHP decides from nullability: a `?type` property is optional, and anything non-nullable is required. To preserve the Java behavior, keep the PHP properties non-nullable.

**Types.** The PHP SDK translates native PHP 8 types directly. `int` gives `"integer"`, `float` gives `"number"`, `bool` gives `"boolean"`, and `string` and `array` give `"string"` and `"array"`. A property typed as a class that implements `StructuredOutputModel` becomes a nested object.

**Array elements.** PHP emits an `items` schema in one case only, when the elements are nested `StructuredOutputModel` classes. Declare them with a `/** @var MyModel[] */` docblock or with `#[Constrained(itemClass: MyModel::class)]`. Lists of scalars, whether `string[]` or `int[]`, come out as a bare `{"type":"array"}` that says nothing about the elements.

```php
class Author implements StructuredOutputModel { use StructuredOutputModelTrait; public string $name; }

class Article implements StructuredOutputModel
{
    use StructuredOutputModelTrait;

    public string $title;       // required
    public ?int $pageCount;     // optional

    /** @var Author[] */
    public array $authors;      // has an items schema
}
```

Wrapping each author in the small `Author` model, as above, gives the array a described element type that a `string[]` of names would lack.